**Our agent loop executes every tool call it finds in a response, whatever the stop reason. Does that need a guard for refusals?**

Yes. With Resumable Messages on the Claude API (beta, header `resumption-2026-10-08`), your application must not run tool calls from a refused response. Add a check for a `refusal` stop ahead of your tool dispatcher and skip execution when you see one. Then read `stop_details.resumption` to decide what happens next. Its `type` has two outcomes: `available_on_other_model` means another model can take over the turn, and the object carries a token for the retry, which you must send within 5 minutes. `unavailable` means no handoff is possible. The ban on running those tool calls holds for both values.